If `claude update` or `claude install` installs nothing for a Claude for Government member, an organization setting may be the reason. A breaking change in release 2026.11.24.1 gave both Claude Code commands that behavior under two conditions: the organization's **Config** page has a **Claude Code** section, and **Block automatic updates** is on. A package manager is the way to deliver new versions of the Claude Code command-line tool in that situation.